Noor administers a small web shop and wrote a guard meant to stop Claude Code from running the deploy script on Fridays. The guard complains on schedule, but the site gets deployed anyway.

She attached it to the wrong event. By the time a `PostToolUse` hook fires, the tool has already run: files are written, commands executed, network requests sent. Returning `decision: "block"` at that stage only adds an explanation next to the result. Rewriting the output doesn't reach everywhere either, because OpenTelemetry tool spans can capture the original output before the hook runs.

To prevent or modify a tool call before it runs, Claude Code offers the `PreToolUse` hook. Noor should move her Friday check there and keep `PostToolUse` for feedback to Claude after execution.